Search snippets can serve as a filter. An agent on Claude Platform does not have to pull down every page a query turns up: Claude can look over the snippets first, select the two or three candidates that seem relevant, and retrieve only their full content. Web search provides the candidate URLs and web fetch retrieves the chosen pages. This pattern of selective retrieval is known as cite-then-fetch.